**Q: I assumed every desktop call from Claude arrives as a tool named "computer". Is that how I should match them?**

That holds for the earlier `computer_20251124` tool, where the action sits in `input.action`. It doesn't hold for the current computer toolset, `computer_toolset_20260801`. With the toolset, each `tool_use` block's `name` is the member tool itself: `screenshot`, `left_click`, `type`, `zoom` and so on. The word "computer" appears in a separate field, `"toolset_name": "computer"`.

Check `toolset_name` to recognize a desktop call, then read `name` to learn which action to run. Claude often makes several of these calls in a single turn, so your agent loop has to go through every `tool_use` block in the response.